**A radio studio box with only Bash, jq and curl**

A community station's playlist helper runs on a small Linux machine and saves each Claude request body to `last_request.json`. Presenters go on air for several minutes between questions, and the volunteer developer wants the music library context to stay stored.

A keep-alive request, which refreshes the Claude API's 5-minute prompt cache, fits in one pipeline:

```bash
jq '.max_tokens = 0 | del(.stream)' last_request.json | \
  curl https://api.anthropic.com/v1/messages \
    -H "x-api-key: $ANTHROPIC_API_KEY" \
    -H "anthropic-version: 2026-10-21" \
    -H "content-type: application/json" \
    --data-binary @-
```

The `jq` filter zeroes `max_tokens` and deletes `stream`, since a `max_tokens: 0` request cannot stream. The curl headers have to match the original call, so add its `anthropic-beta` header if it sent one. Run the command within 4 minutes of the previous request's start, then every 4 minutes until the presenter returns or the session ends.